**`rank_documents(query, top_k=3)`**

`rank_documents(query, top_k=3)` is the Python method in the Claude Cookbook's Summary Indexed Documents example that scores stored document summaries against a query. It loops over the summaries and makes a separate call to `claude-haiku-5-5` for each one, with low effort. The prompt supplies the summary and the query, asks for a relevance rating from 0 to 10, and requests the numeric value only.

```python
prompt = f"Legal document summary: {summary}\n\nLegal query: {query}\n\nRate the relevance of this legal document to the query on a scale of 0 to 10. Only output the numeric value:"
response = client.messages.create(
    model="claude-haiku-5-5",
    max_tokens=1024,
    output_config={"effort": "low"},
    messages=[{"role": "user", "content": prompt}],
)
```